**Keeping a stream alive through your longest thinking pause**

Some Claude Code turns fail behind a Claude apps gateway because Claude thinks for a long time, the stream delivers only pings, and Claude Code ends it and retries without streaming. The remedy is sized by your longest thinking pause, which the stream has to survive in full. If you haven't measured that pause, begin with `1800000`. The number goes into `CLAUDE_STREAM_IDLE_TIMEOUT_MS`, delivered through a gateway policy. Raising only the proxy's timeout is not enough, because non-streaming requests still fail after Claude Code's own wait, 300 seconds by default.